"Unsigned means unknown" is the rule that a developer at a courier cooperative hard-coded into a widget showing Claude security settings. Single sign-on, which nobody signed off, is drawn gray although claude.ai rates it.

Security posture in claude.ai treats the two rated kinds of control differently when no attestation (a person's recorded statement about the control) is in effect. An automatic control such as `sso_enabled` follows its check of the current value against the recommended one. A manual control such as `oauth_conditional_access`, which a person must judge because Anthropic can't read the setting, becomes Not attested (`not_attested`).

The widget should stop deriving status itself and display `rating` from the Compliance API's Security posture results endpoint, read with `read:compliance_org_data` or `read:org_audit`. Gray then fits `not_attested`, which only manual controls receive.